**Q: What do I say to get a cash forecast from Anthropic's Small Business plugin?**

Plain language works. The plugin's cash-flow-snapshot skill is meant for when a user asks "forecast my cash flow" or "will I make payroll," mentions "runway," or says "cash crunch." Its quick-start example prompt is:

> "Will I make payroll next month?"

For a request like that, the skill has Claude pull the current bank balance, receivables, payables and fixed costs from connected tools, then calculate expected inflows and outflows across 30, 60 and 90-day windows. The plugin lives in the anthropics/knowledge-work-plugins GitHub repository.